The model-and-effort ladder in the Claude Cookbook cost optimization guide (published August 9, 2026) is a Python loop over label, model and effort tuples for the Claude API. Opus and Sonnet rungs carry an explicit effort of "high", "medium" or "low". The Haiku rung carries `None`, since Haiku 4.5 takes no effort parameter. `OPUS`, `SONNET` and `HAIKU` are the notebook's model constants, and `run_eval` and `adjudicate` are its own helper functions for scoring the eval and deciding a claim.

```python
for label, model, effort in [
    ("opus · effort=high", OPUS, "high"),
    ("opus · effort=medium", OPUS, "medium"),
    ("opus · effort=low", OPUS, "low"),
    ("sonnet · effort=high", SONNET, "high"),
    ("sonnet · effort=medium", SONNET, "medium"),
    ("sonnet · effort=low", SONNET, "low"),
    ("haiku", HAIKU, None),
]:
    for trial in (1, 2):
        run_eval(
            partial(adjudicate, model=model, effort=effort, cache=True),
            label,
            quiet=True,
            trial=trial,
        )
```